Getting a webpage opened for Claude takes a round trip between your application and the Messages API. Claude's first reply doesn't hold the final answer; it ends with `stop_reason: "tool_use"` and lists at least one `tool_use` block naming an action, for example `navigate` followed by `read_page`. Your executor (the component that drives the browser) performs them, and your following request carries the outcomes as `tool_result` blocks. The cycle begins with a request that includes `browser_toolset_20260801`, the type of the browser use tool.